Checking a spreadsheet's formulas, tying one LP statement to a fund's NAV pack, producing a .xlsx file without a live Excel workbook, and auditing a whole batch of statements are four separate jobs. In the Claude marketplace, they are handled by audit-xls, nav-tieout, xlsx-author and statement-auditor respectively, and all four come included in one plugin named Statement Auditor.